# Decision Guide: Can Our Organization Start on Claude SSO?

Single sign-on (SSO) lets people log in to Claude through the company's Identity Provider (IdP), such as Okta or Google Workspace. These four questions settle whether and where to begin.

**Does our account type qualify?** SSO is offered on Team plans, on Enterprise plans, and for Claude Console organizations.

**Which settings page do we use?** For Claude, domains are verified under **Organization and access** (claude.ai/admin-settings/organization). For Console, use **Identity and access** (platform.claude.com/settings/identity). If that Console page is missing, check whether its condition is met: it appears only after you have worked with Sales to enable SSO or completed a merge proposal.

**Can we include all of our email domains?** The answer depends on how many IdPs manage them.

| Situation | Supported in one organization? |
|---|---|
| One domain, one IdP | Yes |
| Several domains, all managed through one IdP | Yes |
| Several domains from separate IdPs | No |

A company whose two domains both sit in Okta can verify both. A company with one domain in Okta and another in Google Workspace cannot verify both within the same organization.

**Will verifying a domain disrupt people who already use Claude?** It will not. Verification proves that you own the domain and allows you to configure SSO for accounts on it. Existing users keep their access, which is affected only once SSO has been set up and explicitly enforced.